**I'm porting a Python script that reads our Claude IP allowlist into a plain HTTP client. The original never set any beta header, so I assume none is needed?**

The header was there; the SDK added it for you. The Admin API's IP allowlist feature is in beta, and every request to it, read or write, must carry the `anthropic-version` header and this beta header:

```
anthropic-beta: admin-ip-allowlist-2026-10-22
```

The Anthropic SDK and the `ant` CLI send the beta header automatically, which is why a call such as `client.beta.organization.ip_allowlist.retrieve()` in Python works without mentioning it. Once you build requests to `/v1/organizations/ip_allowlist` by hand, setting both headers becomes your job, in addition to sending your credential.